**For EFS purposes, is Claude Platform on AWS treated as "Claude Platform" or as a cloud platform?**

*The name has both in it, and our offering is non-promptable.*

It's treated as a cloud platform. For Enterprise Frontier Safeguards (EFS) on a non-promptable offering (one that reliably limits the instructions to Claude, the output, or both), Claude Platform on AWS sits in the cloud platform category, separate from Claude Platform itself.

To learn which of your end customers have to be eligible there, start with the requirements for each kind of offering, at https://platform.claude.com/docs/en/manage-claude/user-profiles/promptable-offerings/requirements. The rule that lets you serve all end customers of a non-promptable offering is stated for EFS on Claude Platform, so don't assume it covers your AWS deployment.